Two accountants at the same firm give Claude Cowork similar web tasks. On Aisha's machine Claude works in her Chrome window; on Ben's it opens a panel inside the desktop app. Ben wonders whether something is misconfigured.

Nothing is wrong. Their firm, on a Team plan, has enabled both Claude in Chrome (the extension) and the Cowork built-in browser (Claude's own browser in the desktop app). When both are on, on Team or Enterprise plans, each person has a preferred browser that Claude uses for web tasks. People already using Claude in Chrome, like Aisha, keep it as their preference. People without the extension, like Ben, get the built-in browser.

Each user makes the choice with the Preferred browser toggle in Settings > Cowork.